Two fitness studios in different cities have similar names, and one has sent the other a letter demanding a change. The recipient's lawyer suspects a deal could suit both sides. Option B, negotiate, in the cease-desist skill of Anthropic's ip-legal plugin (claude-for-legal repository) covers this case.

The skill says negotiation fits when a middle-ground business deal resolves the dispute, such as a license, coexistence or a rebranding timeline. The next step is a holding letter plus opening a negotiation track. The path commits time, and it requires care on settlement-communication posture. Protection under FRE 408 or a state equivalent, the skill warns, "attaches from substance and context, not labeling alone," so a label on the correspondence does not by itself secure that protection.